Session creation is where a developer opts in to letting an agent go on working and answering messages during its tool calls in the Claude Managed Agents beta. The feature, async tools, alters how the client answers tool calls, so that handling deserves a look beforehand. The value to send is the object `{"type": "enabled"}`. It belongs in the create request field called `AsyncTools` in C# and Go, `asyncTools` in Java and PHP, and otherwise `async_tools`.